**How to check the Android side of a React Native app that uses the Zoom Meeting SDK**

The partner-built Zoom plugin in the GitHub repository anthropics/knowledge-work-plugins is a Claude plugin for planning, building, and debugging Zoom integrations. Its Meeting SDK skill has a React Native part, and that part includes a short set of Android setup notes. The steps below follow those notes.

1. Start from the Gradle dependency. Gradle is the build tool that declares an Android project's libraries. The notes give this line as representative, taken from the SDK package example:

```gradle
implementation('us.zoom.meetingsdk:zoomsdk:6.7.2')
```

2. Look at the language target for compilation. The notes observe that the SDK sample uses Java/Kotlin target 17. This is a detail seen in the sample, so compare it with what your own project uses.

3. Know where the `language` setting is read. According to the notes, the native bridge, meaning the layer between React Native code and the native Android code, consumes `language` during `updateMeetingSetting`.

4. Verify everything against your own app. The notes say: "Always verify against your app's RN/Gradle/Kotlin compatibility matrix." RN stands for React Native, and a compatibility matrix is the set of React Native, Gradle and Kotlin versions that work together in your app. The dependency version 6.7.2 and the target of 17 both come from Zoom's example material, so both need this check before you adopt them.